**One model, several names in the usage report**

A platform engineer named Daniel aggregates per-model usage from agents written with the Claude Agent SDK for Python. The same model showed up under different provider-specific aliases, and his type checker could not help because each entry was typed as `Any`.

Version 0.2.126 changed the type of `ResultMessage.model_usage` from `dict[str, Any]` to `dict[str, ModelUsage]`. `ModelUsage` was a new TypedDict (a dictionary type with declared keys) that mirrored the TypeScript SDK's shape. It included `canonicalModel` and `provider` fields for stable model identification across provider-specific aliases. Both are optional, so Daniel reads them with `.get()`:

```python
def models_used(result: ResultMessage):
    for name, usage in result.model_usage.items():
        yield usage.get("canonicalModel", name), usage.get("provider")
```

He groups his report by `canonicalModel` when it is present and falls back to the dictionary key when it is absent.